**A colleague told me Claude CMEK needs a brand-new Google Cloud KMS key. We already have one we'd like to use. Is that ruled out?**

Your colleague is mistaken: a key you already own can serve as Claude's customer-managed encryption key (CMEK). You skip key creation and do two things in order.

First, add the organization label `anthropic-org-<ORGANIZATION_UUID>` with the value `true`, using your Anthropic organization ID in lowercase. Verification fails if it's missing.

Second, grant Anthropic's service account access on the key itself, not the key ring or project. The account is `anthropic-cmek-client-us@gcp-anthropic-cmek-clients.iam.gserviceaccount.com`, and it needs both `roles/cloudkms.cryptoKeyEncrypterDecrypter` and `roles/cloudkms.viewer`. Then give the key's full resource name to whoever adds it in Claude.